The "control" skill is a set of instructions for Claude that is included in the InHeat Control plugin. It tells Claude how to answer questions about InHeat projects, buildings, apartments, controllers, heating zones and meters using the InHeat Control connector. It also explains how to connect that connector. The plugin as a whole is read-only and is meant for InHeat customers in the European Union.